A nightly cleanup job at a bike rental company removes outdated agent notes, but only if they still match what the job saw earlier. One morning Fatima finds that a removal was refused, and she wants to know what the refusal means.

Her log shows HTTP status 409 with an error whose `type` is `"memory_precondition_failed_error"`. In the beta Memories API for Claude Managed Agents, this is `BetaManagedAgentsMemoryPreconditionFailedErrorObject`, returned when a request's precondition doesn't hold for the memory's current state. A precondition is a condition that the caller attaches to the request, such as `precondition` on an update or `expected_content_sha256` on a delete.

Fatima's job sent `expected_content_sha256` with its delete, and that condition did not match the memory as it now stands. The error object carries `type` and an optional `message` string.